**`created_at`, `accessed_at`, and `reason_code`: copied as served**

`created_at`, `accessed_at`, and `reason_code`, like every string in a leaf (an event's entry in the beta Access Transparency transparency log), are taken byte for byte from the Compliance API's Activity Feed event. A timestamp re-derived from some other representation has to reproduce the served text, which is RFC 3339 UTC ending in `Z`.

| Field | Fractional digits |
| --- | --- |
| `created_at` | None when microseconds are zero, otherwise exactly six |
| `accessed_at` | Zero, three, six, or nine, the shortest that preserves its nanoseconds exactly |